**`client.beta().organization().federation().issuers()` in the Anthropic Rust SDK**

`client.beta().organization().federation().issuers()` is the beta accessor for an organization's federation issuers in the Anthropic Rust SDK. Its endpoints sit under `/v1/organizations/federation_issuers`. The five methods are `create`, `retrieve`, `update`, `list` and `archive`, and `delete` is not among them. Awaiting `list` returns `Page<BetaFederationIssuer>`, and every other method returns `BetaFederationIssuer`.

```text
create(IssuerCreateParams)      POST /v1/organizations/federation_issuers
retrieve(IssuerRetrieveParams)  GET  /v1/organizations/federation_issuers/{federation_issuer_id}
update(IssuerUpdateParams)      POST /v1/organizations/federation_issuers/{federation_issuer_id}
list(IssuerListParams)          GET  /v1/organizations/federation_issuers
archive(IssuerArchiveParams)    POST /v1/organizations/federation_issuers/{federation_issuer_id}/archive
```